Two Fable models, two Opus models, one Mythos model, one Sonnet model and zero Haiku models add up to a six-model list for mid-conversation effort changes. By version, they are Claude Fable 5.2 and 5.1, Claude Opus 5.6 and 5.5, Claude Mythos 5.2 and Claude Sonnet 5.6. Using them requires this field in the JSON request body:

```json
{
  "anthropic_beta": ["mid-conversation-output-config-2026-07-01"]
}
```

That list and that requirement define the per-message effort beta on Amazon Bedrock (`bedrock-runtime`).